# How to answer a waiting session from the peek panel in Claude Code

Agent view (`claude agents`, in research preview, so shortcuts may change) shows each background Claude Code session as a row. The peek panel lets you read and answer a session without opening its full transcript, and most of the time it is all you need.

1. **Open the panel.** Select a row and press `Space`. For a session that is waiting on you, the exact question appears above the reply input. A finished session shows its result, and a working one shows its full status sentence. Linked pull requests come next.
2. **Check how long it has waited.** A line such as `waiting 3m` measures the time spent waiting on you. The age at the row's right edge is a different figure, counted from the session's start.
3. **Answer according to what it is waiting for.**
   * *Predefined choices:* they are listed by number. With the reply input empty, press a number to fill in that choice, then press `Enter`. You can also type your own answer.
   * *No predefined choices:* type the answer. If the empty input shows a suggested reply, `Tab` fills it in so you can edit it before sending.
   * *A permission prompt or another dialog,* such as a sandbox prompt or an MCP server's request for input: a reply will not answer it. Leave the reply input empty and press `→` to attach.
4. **Use other input when it suits.** Start the reply with `!` to send a Bash command. If voice dictation is enabled in hold mode, hold your push-to-talk key while the reply input has focus; this also works in the dispatch input at the bottom of agent view.
5. **Move on.** `↑` and `↓` peek at neighboring sessions while the panel stays open.